# Questions and answers: binding and function in the binder-gauntlet dossier

**Where do binding and function fall in the report?**
The dossier template of binder-gauntlet, a skill in Anthropic's life-sciences repository for designing and checking de novo miniprotein binders, numbers its sections 0 to 9. After the Summary (0) come Binding evidence beyond the objective (1) and Function (2). The rest are Specificity and species cross-reactivity (3), Robustness (4), Native context (5), Developability (6), Interface metrics (7), Candidates set aside (8) and Not checked, and why (9).

**What does section 1 report for each design?**
It reports a summary of interface confidence per predictor × seed, DockQ and iRMSD to the designed pose, and a consensus call. DockQ and iRMSD (interface RMSD) measure how closely a predicted complex matches a reference pose, which here is the designed one.

**How does a reader tell design tools from checking tools?**
A table lists the predictors used in design or scoring against the predictors used for the check. One sentence on independence then says which of the checking models share training data or architecture with the design tools.

**How is function assessed?**
Section 2 uses a superposition test, in which the design is overlaid on the complex of the target with its natural partner or a known ligand.

**What comes out of that test?**
Each design receives a clash volume or a count of clashing atoms, a footprint overlap fraction, and a call written as "predicted blocker yes/no".